For a consultancy that tracks the electric bicycle market, a developer has settled on the design: Claude should look up current prices and sales figures, then turn them into tables for clients. What remains is writing the exact declaration for the Claude API request.

This is the research agent combination, made of two Anthropic-provided tools. Each entry in the `tools` array has a `type` and a `name`. Web search uses the type `web_search_20260209` with the name `web_search`. Code execution uses the type `code_execution_20260521` with the name `code_execution`.

```json
{
  "tools": [
    { "type": "web_search_20260209", "name": "web_search" },
    { "type": "code_execution_20260521", "name": "code_execution" }
  ]
}
```

The snippet contains only the `tools` array, which goes inside the full request. With it, search finds the sources, and Claude writes Python to analyze and tabulate the data.